**Fixing a mislabeled link in an internal wiki on Claude Opus 5.5**

Imagine a team wiki where the entry "Opus 5.5 safety evaluations" points to the platform.claude.com release notes. That link is wrong, since what the release notes hold is the prompt Claude Opus 5.5 uses on claude.ai and the Claude apps, known as its system prompt. Safety evaluations and deployment decisions are on www.anthropic.com instead. The corrected entry should point to https://www.anthropic.com/claude-opus-5-5-system-card, the document named the system card.